Claude Tag, the beta product that adds Claude to a Slack channel, gained support for personal connectors in channels, as Anthropic announced on September 24, 2026. A personal connector is a tool that a person has connected to their own Claude account. Claude can use it for requests which that person makes in the channel. Nobody else can use those connectors, and their owner controls how the output is presented.